A strategy director doubts that any AI system could produce work she would sign off without editing. She asks whether anyone has tested that on a complete, real assignment.

JAKALA did, according to Anthropic's case study of the Milan data and AI company. It gave several frontier models the same job: handle a full week's media-performance analysis for a luxury cruise client, end-to-end, including tool calls into JAKALA's geo-intelligence engine. Only Claude's output cleared JAKALA's senior strategy directors without revisions. Amedeo Guffanti, Global Managing Director of JAKALA's Activation Business Line, recalled: "That was the signal. We were no longer talking about a generative tool. We were talking about a colleague." JAKALA went on to build its production agents on the Claude Agent SDK, using Claude Opus 4.6, Claude Sonnet 4.6, and Claude Haiku 4.5 at the time of the study.